**Oral exam notes: multi-step repairs on an MCP tunnel**

An examiner asked a candidate administrator for Claude Enterprise to talk through three repairs from start to finish. All answers assume release 3.0.0 or later if the tunnel is from the research preview.

*Examiner:* Your Docker Compose tunnel has an expired server certificate, and Docker says `bind source path does not exist`. Where do you begin?

*Candidate:* With the data directory. That message can mean all of `data/` was lost, and then I create the directory again before touching the certificate.

*Examiner:* The directory is back, and the setup component issues this certificate. List the rest.

*Candidate:* I work on the first host, or in the cluster for Helm. If the last setup run failed, I run setup again. Then I run the renewal, run setup if the renewal log asks for it, put the new certificate in use, and correct whatever stopped the daily renewal.

*Examiner:* A different case. A member's browser sign-in succeeds, yet the connector never connects.

*Candidate:* Usually Claude can't reach the token endpoint, so the token exchange should go through the tunnel. I add a route for the authorization server. An Owner and I then open the Tunnel OAuth configuration and put that route's tunnel hostname in **Token endpoint** and in any **Registration endpoint**.

*Examiner:* What do you tell members?

*Candidate:* That they have to connect again once those steps are complete.